Nineteen is the number of tools shown on the Claude marketplace for one documentation plugin. Most of them have names dealing with documentation, suggestions or tasks, for example `search_documentation`, `close_suggestion` and `get_task_status`. Outside those groups, the list also holds `connect_integration` and `get_account_status`. This 19-tool plugin is Promptless, which carries the tagline "Search, read, and edit your documentation."